For an ordinary agent that lets Claude call something like `search_database` and simply runs whatever is requested, hand-writing the loop on the Messages API is not the recommended route. Start with the SDK's tool runner, in beta, which performs the loop for you. Switch to the manual agentic loop when a person must approve calls, when you need custom logging, or when execution is conditional. Async tools, which the runner cannot handle, are a further reason to write the loop yourself.